# Help desk replies: four tickets about a scheduling app that signs in with Claude

A platform engineer answered these tickets from colleagues building on signing in with Claude, a beta feature.

**Ticket 1: "The approval page never shows an organization picker. Is it broken?"**
That is expected. Our request contains only sign-in scopes (drawn from `openid`, `email`, `profile`, and `offline_access`) and has no `connection_type`, so it needs no organization and the person isn't asked to select one. Requests of any other kind, such as those for Linked billing, do need one of the person's Claude organizations. Please don't add `connection_type`, `connection_auth_target`, or `user_profile_id` to the request: sign-in doesn't use them.

**Ticket 2: "Without a picker, how do we keep the app to our own staff?"**
Use the app's **Who can link** setting. It can restrict sign-in to members of our organization even though the request itself needs no organization.

**Ticket 3: "I want to request `offline_access`. Is it on already?"**
Not on a new app. An app created for sign-in begins with `openid`, `email`, and `profile` turned on. Open the app's **Permissions** tab, turn on **Offline access**, and then add the scope. The app will receive a refresh token that represents the other scopes it requested.

**Ticket 4: "I added `max_age`, then `prompt=login`, and nobody was asked to log in again."**
Those two parameters don't cause a new sign-in to Claude. If the goal is to find out how long ago the person signed in, read the `auth_time` claim.